Suppose an administrator uses MDM or a bootstrap server to give Claude Desktop on 3P users two remote MCP servers: a ticketing server whose request headers come from a helper executable and stay valid for 900 seconds, and a search server with OAuth sign-in and its delete tool blocked. Both become objects in one JSON array:

```json
[
  {
    "name": "ticketing",
    "transport": "http",
    "url": "https://tickets.example.corp/mcp",
    "headersHelper": "/opt/corp/bin/corp-sso-token",
    "headersHelperTtlSec": 900
  },
  {
    "name": "internal-search",
    "transport": "http",
    "url": "https://mcp.example.corp",
    "oauth": true,
    "toolPolicy": { "search": "allow", "delete_document": "blocked" }
  }
]
```

The helper path shown here suits macOS and Linux, not Windows. The key that holds this array is `managedMcpServers`.